Two engineers at a market-research agency disagree over which credential their automated recorder should carry. It runs on Linux and joins interviews that clients host on separate Zoom accounts, and one engineer assumes any of the available tokens is equally suited.

For a bot, the Meeting SDK Linux reference in the partner-built Zoom plugin (anthropics/knowledge-work-plugins) names a preference: the App Privilege Token (OBF) is marked "Recommended for bots." The other two options carry no such label. The ZAK Token is the Zoom Access Key, and the On Behalf Token is described as being for specific use cases. The choice matters because the reference says that beginning March 2, 2026, apps joining meetings outside their account must be authorized. The engineers settle on the App Privilege Token, and they find an `app_privilege_token` field in the `JoinParam4WithoutLogin` structure, commented "App privilege token (for raw data)".